**Upwork plugin for Claude: what are the search tools called?**

Three tools in the Upwork plugin's list have "find" in their names:

```
upwork__find_freelancers
upwork__find_jobs
upwork__find_saved_jobs
```

Every tool that the plugin lists starts with the prefix `upwork__`, which is the word "upwork" followed by two underscores. The search tools match the plugin's two audiences, since clients use the plugin to search for talent and freelancers use it to find work. The plugin's Claude marketplace listing gives the tool names without parameters or descriptions.